The `hazard-` prefix covers nine tools in Cotality's MCP server, which is listed in the Claude marketplace for access to Cotality's property and location intelligence. Seven of the nine are risk tools:

```
hazard-get_crime_risk
hazard-get_earthquake_risk
hazard-get_fire_risk
hazard-get_flood_risk
hazard-get_hail_risk
hazard-get_lightning_risk
hazard-get_wind_risk
```

The remaining two are `hazard-get_building_data` and `hazard-get_geocode`, which carry the same prefix without the `_risk` ending.